Disk space keeps running out on a podcast editing service, yet its housekeeping agent won't clear out old render files. The developer checks the instructions given to Claude Fable 5.2 and finds a line written to prevent careless cleanup:

```text
never delete files
```

The intent was "be careful", but Claude Fable 5.2 reads any instruction containing "never" as absolute. If the agent is supposed to stay responsible for deletion, the exception has to be spelled out. This wording does so:

```text
ask for approval before deleting files
```

Deletion now remains part of the agent's job, gated by a human's approval. The same check is useful for other "never" rules in prompts, notes and memory: where exceptions exist, state them explicitly. The service should still keep its own confirmation step for risky or irreversible actions, and make the edit in new conversations only.